An inventory-sync agent for a bicycle shop has a stored API key that currently gets inserted into headers and bodies alike. The developer wants to stop body insertion but fears that sending a partial update will also turn off headers and break authentication.

A partial update is safe here. In Claude Managed Agents vaults (beta), an `environment_variable` credential's `injection_location` object has two booleans, `header` and `body`, that control where the real secret replaces the sandbox's opaque placeholder. On update these fields merge one by one, so she sends only the one that changes:

```json
{"injection_location": {"body": false}}
```

Body substitution stops and `header` keeps its current value. Create works differently: there, a field omitted from a supplied object defaults to `false`. The update still has to leave at least one location enabled.